**Checking schemas before a claude-for-legal pull request**

Before opening a pull request against `claude-for-legal`, a contributor should reproduce on their own machine the checks that `anthropics/claude-plugins-official` applies in CI, since both repositories share those conventions. The authoritative check is schema validation, and it has three targets: the manifest `.claude-plugin/marketplace.json`, every top-level directory holding a `.claude-plugin/plugin.json`, and the vendor plugin at `external_plugins/cocounsel-legal`. All three go through the same command, `claude plugin validate`, for example:

```bash
claude plugin validate external_plugins/cocounsel-legal
```